In "Back to Individual Contributor (IC)", a guest lecture listed on claude.com for December 17, 2026, Ryan Law of Grab is to speak on two personal topics. The first is how he decided that an individual contributor (IC) role, one without people management, was right for this stage of his career. The second is what he is still learning about leading as an IC at a time when, in the listing's words, "AI agents fundamentally change how software gets built."